Elena has a working prototype but no paying customers yet. She wanted to hear from people who had crossed that gap, and to learn which decisions had mattered along the way.

The Founder stage at Code with Claude: Extended San Francisco, Anthropic's May 7, 2026 event, was built around that question. It featured founders and technical leaders from startups built on Claude. They were to walk through the bets they made, the road from prototype to first revenue, and the judgement calls they had made. Anthropic explained the focus with a claim of its own: when anyone can build, the founder's edge is knowing what to build and sticking with it. For someone in Elena's position, the stage offered accounts of choices and persistence from startups building on Claude.